# How to run `/big-bets` in Claude Code

`/big-bets` is a Claude Code command that finds and ranks large jobs, such as a new feature or a cost fix, that could make or save you the most money. The research happens in a cloud session, which is a Claude Code session that runs on cloud infrastructure. The command is in public beta on some plans, is unavailable in organizations with the HIPAA configuration, and requires access to auto mode.

1. **Enter the command.** Type `/big-bets` at the Claude Code prompt or in a new cloud session. If you have a goal or an idea in mind, write it after the command to focus the search:

   ```text
   /big-bets cut our cloud bill
   ```

2. **Read the dialog and confirm.** The dialog tells you if the run uploads your repository. Once you confirm, a cloud session starts in auto mode.

3. **Add material.** After the session starts, open it and attach your project's bills and usage data, which helps Claude find more jobs. Connectors you have already set up are usable too. Name a connector in a message in the session to point Claude at it.

4. **Wait for the results.** Most runs finish within an hour, and Claude posts the results in the cloud session.

5. **Pick a job.** Reply in the session with the job's number. If artifacts are available to you, there is a second route: open the linked artifact, click **Start** on a job, and send the message it prepares.

On a Team plan, you may see `Ask your admin to turn on /big-bets`. An Owner can turn on the **Big bets** toggle at **Organization settings > Claude Code**.